**`additionalContext` for Stop and SubagentStop hooks (Claude Agent SDK for TypeScript)**

`additionalContext` is a field of `hookSpecificOutput` that Stop and SubagentStop hook events have supported since version 0.3.163 of the Claude Agent SDK for TypeScript. It lets these hooks give feedback that is not an error, and the turn continues.

```ts
// in the output of a Stop or SubagentStop hook
hookSpecificOutput: { additionalContext: 'Run the tests before finishing.' }
```